**Q: Our self-hosted Claude Managed Agents server is completely down and I'm about to restore the database. How can I still find out which agents are paused?**

Start the new release's servers only, with no sandboxes, and read the list from them before restoring. As an administrator, call:

```
GET /v1/agents?include_archived=true
```

Go through every page and write down each agent whose `status.type` is `pausing` or `paused`. Those are the agents to pause again afterwards, since a restore undoes pauses made after the backup. On Kubernetes, read the list a second time just before you stop the servers for the restore.

Put off the read until after the restore only if the new release's servers can't start at all.